Zoom's classic OAuth scope `phone:read:admin` covers reading call-routing objects in Zoom Phone, according to the Classic OAuth Scopes reference of the partner-built Zoom plugin in Anthropic's knowledge-work-plugins repository. For call queues it includes the list, details, members and recordings. For auto receptionists it includes the list, details, policy and IVR. The same permission covers shared line groups, shared line appearances, call pickup groups, monitoring groups, call handling settings and directory backup routing rules.